**Q: How do I change a Claude Tag Bundle's instructions from TypeScript, and can I read them back afterward?**

Use Update Bundle, which sets a Claude Tag Bundle's instructions. It was added in version 1.9.0 of the Anthropic TypeScript SDK, released on 2026-11-16. The same release began returning `instructions` on Bundle, so on 1.9.0 or later you can both set the instructions and read them from the Bundle object.

Version 1.9.0 had one other feature: it added source and error codes to the read endpoints for RBAC (role-based access control) Roles.